If content is encrypted under an organization's customer-managed key and that key is unavailable, the Compliance API cannot return it. On the Retrieve local session messages endpoint, which reads one local session's transcript, such a turn arrives with an empty `content` array. Its `provenance` field, which describes where a turn's content came from, has the type `content_unavailable`, and the reason given is `cmek_key_revoked`.